For Claude to analyze a screen recording, a bug report, a tutorial or any other video content, one approach is to pull out the video's key frames using scene detection and let Claude work from those. The Claude marketplace lists a plugin that describes itself as doing this, summing up its purpose as giving Claude "eyes for video." That plugin is LetMeWatch.